**Filling in a change ticket to remove a workspace's bucket. Any prerequisite involving Safety Cases?**

*Customer-owned Amazon S3 storage under Enterprise Frontier Safeguards (EFS). I planned to handle the open cases after the maintenance window.*

Reverse the order. In EFS (beta), two things must happen before you change or remove a workspace's bucket: you respond to that workspace's open Safety Cases, and you wait until they close. Sending a response is only the first half, so list both conditions on the ticket.

If the bucket is changed or removed first, Anthropic might not read your response file. The rule is the same whether you're moving the workspace to a new bucket or ending its use of the bucket altogether.